# Chat tab controls in Claude Desktop third-party deployments, June 2026

Administrators of third-party (3P) deployments of Claude Desktop control features through managed configuration keys, which are named settings that an administrator provisions for users. The keys that govern the Chat tab changed twice within three days in June 2026.

Claude Desktop v1.13576.0, released on 2026-06-16, introduced the Chat tab to 3P deployments as a beta feature and tied it to the key `chatTabEnabled`. A second, separate key, `chatCodeExecutionEnabled`, let Claude analyze attachments and create files such as spreadsheets and presentations by running code in an isolated sandbox scoped to the session's attachments. It was off by default. That release also added a master switch, `betaFeaturesEnabled`. Setting it to false disabled every beta feature in the deployment, the Chat tab included.

Two days later, v1.14271.0 (2026-06-18) reworked both of the latter keys. It renamed `chatCodeExecutionEnabled` to `chatAdvancedFileAnalysisEnabled` and marked the change as breaking, so any managed configuration that set the old name had to be updated. Under the new name the key still let Claude analyze attached files, such as spreadsheets and presentations, by running code in a sandbox limited to the session's attachments, and it stayed off by default.

The same release deprecated `betaFeaturesEnabled` and directed administrators to the per-feature keys instead. From then on, the Beta label in the Setup window was informational only.

| Key | Added | Status after v1.14271.0 |
|---|---|---|
| `chatTabEnabled` | v1.13576.0 | Per-feature key for the Chat tab |
| `chatCodeExecutionEnabled` | v1.13576.0 | Renamed (breaking change) |
| `chatAdvancedFileAnalysisEnabled` | v1.14271.0 | Per-feature key, off by default |
| `betaFeaturesEnabled` | v1.13576.0 | Deprecated |